**`max_list_cost` is checked between model requests**

`max_list_cost`, the cap in a Claude Managed Agents session budget (beta), is enforced between model requests rather than in the middle of one. The request that crosses the line is allowed to finish, and the session pauses after it. As a result, the recorded `list_cost` can end up slightly higher than the cap, for example $0.12 against a $0.10 limit. Choose the cap with a margin of one request in mind.